**Six situations that routinely get miscoded: treatments compared**

The coding rules of the ap-processor skill, in Anthropic's small-business plugin, name six situations that routinely go wrong when vendor bills are assigned to accounts and jobs. The table sets the mistake beside the treatment Claude is told to apply.

| Situation | Mistake | Correct treatment | Reason |
|---|---|---|---|
| Equipment over the owner's capitalization threshold | Expensing it | Fixed asset | It changes the P&L and the tax return |
| Sales tax on a resale purchase | Letting it pass unflagged | Flag it | The owner may be paying tax they are exempt from |
| Freight on materials for a job | Parking it in overhead | Job cost, with the materials | Overhead hides real job cost |
| Deposit or prepayment to a vendor | Expensing it | Prepaid or vendor deposit | Expensing understates the month and double-counts on delivery |
| Credit memo | Netting it silently into an unrelated invoice | Negative bill against the same vendor | The rules say never to net it silently |
| Card charge from Ramp or Expensify | Staging a payment | Code it, with no payment staged | It is already paid, so paying again is a real duplicate payment |

The capitalization threshold is the owner's amount above which equipment counts as a fixed asset. Claude is told to ask for that figure once and remember it. Equipment over the threshold and vendor deposits are both kept out of expenses, but they go to different places: the first to fixed assets, the second to prepaid or vendor deposit.